The Enterprise Admin API key is the credential for managing a Claude Enterprise organization from code. It works through the APIs that its scopes cover, so the scopes on the key decide which APIs it can use. For audits, the Compliance API reads the organization's records. A Claude Enterprise organization is the kind used for Claude apps such as claude.ai.